# Review of a deployment handoff for an MCP tunnel

An engineer created an MCP tunnel on Claude Platform (research preview) in a non-default workspace, and wrote these notes for the colleague who will deploy the in-network tunnel stack with Helm:

```text
Mode:             programmatic access
Tunnel ID:        tnl_...
Tunnel token:     (copy from the detail page)
Federation rule:  (see the tunnel detail page)
Workspace:        not needed
```

**The mode is sound.** Programmatic access is the recommended option. Through Workload Identity Federation, the stack exchanges credentials from your identity provider for short-lived API tokens.

**Remove the token line.** In this mode the stack fetches the tunnel token itself, and it also generates and registers the CA certificate, so nobody has to copy the token by hand.

**Add the tunnel domain.** Every deployment needs it next to the tunnel ID, and both are on the detail page in the Claude Console. A value like `abcd1234.tunnel.anthropic.com` is used twice: as the proxy's `tunnel_domain` and in the server certificate's SAN.

**Fix the pointer to the rule.** Federation rules are organization-level objects and are not saved on the tunnel. The `fdrl_...` ID is on the **Rules** tab of the Workload identity page.

**Add the organization ID.** It is a UUID on the Organization settings page.

**Supply the workspace.** The Tunnels API authorizes by the workspace memberships of the rule's service account. Add the account to this workspace and pass the ID as `api.wif.workspaceId`. A Docker Compose deployment would use `ANTHROPIC_WORKSPACE_ID`.

```text
Mode:             programmatic access
Tunnel ID:        tnl_...
Tunnel domain:    abcd1234.tunnel.anthropic.com
Federation rule:  fdrl_...
Organization ID:  <UUID>
Workspace ID:     pass as api.wif.workspaceId
```